**`review` compared with `failed`**

`review` is a Security posture `status` in the Claude Compliance API that appears only on automatic controls and means the current value is looser than the recommended one. Its `rating` is `failed`. The other status with that rating is `failed` itself, which occurs on automatic and manual controls alike. It means either that the value does not meet the recommendation or that an attestation left out of the response produces the result. The response has no field for the kind of control, but when `status` is `failed`, a `null` `current_value` identifies a manual one.